An escape-room franchisee's hint-writing agent carries a key issued by head office, which has its own separate Claude account. Using that key, a script checks on head office's runs and clears out old stored puzzle notes.

The agent uses Claude Managed Agents (beta), and the script runs in a cloud sandbox with `limited` networking. Head office is "another organization": a Claude organization other than the one that runs the session, and here not one of the franchisee's trusted organizations. With an API key that another organization owns, reading a session fails and deleting a memory store fails too.

Both calls should move out of the sandbox. Some errors reach sandboxes in stages and the API accepts many affected calls before December 14, 2026, so the move comes before that date. Replacing head office's key with a key or access token from the session's organization is not the fix.